Leftover Kubernetes Secrets kept piling up after Amara's on-demand Claude Code runners finished, so she swept them with a nightly cleanup script.

For self-hosted runners behind the self-hosted Agent Proxy (public beta), Job ownership handles this cleanup. Her `spawn-runner` hook, which the orchestrator uses to start on-demand runners, creates the runner's Job first. It then copies the runner's starting secret file into a Secret owned by that Job, so Kubernetes deletes both together. The owner must be set before the Secret is created, so she generates the manifest with a dry run:

```bash
kubectl create secret generic <secret-name> \
  --from-file=environment-secret=<file> \
  --dry-run=client -o json
```

She adds the Job to `ownerReferences` in that JSON and pipes the result to:

```bash
kubectl -n claude-runners create -f -
```

The orchestrator deletes the file in `CLAUDE_RUNNER_WORK_ORDER_FILE` when the hook exits, so the copy has to happen before then.